Twice this month, a full eval pass on a contract-clause explainer had to be thrown away, once for a bad request setting and once for loading the wrong set of cases. The developer wants cheap checks that catch such mistakes early.

Eval hill-climbing (`/claude-api hillclimb`), the loop of changing a Claude-powered app and re-running a fixed eval, puts three gates before a round's full pass:

1. **Premise-probe config levers.** If the change is a setting validated server-side, such as `effort`, run one case to confirm it is accepted.
2. **Print the resolved scope.** Compare case count × reps × model × estimated cost with the approved plan.
3. **Canary.** Before an unattended or expensive pass, run one case and compare its errors and latency with the baseline's.

Each gate costs at most one case, while the pass it protects costs all of them.